Priya, a backend developer at a logistics company, wants her team's shared linting plugins in Claude Code. The plugins live in a repository on the company's self-hosted GitHub Enterprise Server (GHES) instance. She types the short `platform/claude-plugins` form she has used for public catalogs, and Claude Code looks in the wrong place.

A repository that distributes plugins this way is a plugin marketplace. In `/plugin marketplace add`, the `owner/repo` shorthand always resolves to github.com, so it never reaches her company's server. A GHES-hosted marketplace has to be added with its full git URL, and HTTPS is the recommended form:

```bash
/plugin marketplace add https://github.example.com/platform/claude-plugins.git
```

Priya replaces `github.example.com` and the repository path with her own host and repository. GHES support in Claude Code is available on Team and Enterprise plans.